**Q: 400 error with `budget_tokens` 500 on Claude Haiku 4.5. Also with budget equal to `max_tokens`. Valid range?**

Both values are out of bounds. With extended thinking on the Claude API (thinking type `"enabled"` plus a fixed thinking budget), `budget_tokens` has a floor of 1,024 tokens, and anything smaller returns a 400 error. That explains the failure at 500. The ceiling, when you aren't using interleaved thinking between tool calls, is strictly below `max_tokens`: a budget equal to or larger than `max_tokens` also returns a 400 error. With `max_tokens` at 4,000, for example, a budget of 1,024 or 3,999 is within the limits and 4,000 is rejected. Requests that interleave have a different maximum, the model's context window.